**No Connect tokens on the page? Another procedure goes first**

A missing **Connect tokens** section on a Claude Enterprise MCP tunnel's page changes the order of work during a compromise. So does a visible **Beta token** or **Beta** badge. Any one of the three means that the compromise response waits until you have responded for a research preview tunnel. If you arrived at the compromise response from those very steps, do not repeat the research preview tunnel response.